To see each draft and each verdict of a grade-and-revise loop as it happens, a developer using Outcomes in the Claude Managed Agents beta iterates over the session's events and checks each event's `type`. Outcomes is the feature that has a grader agent evaluate a writer agent's artifact against a rubric. The Claude Cookbook does this in Python by passing `managed-agents-2026-04-01` in `betas` to `client.beta.sessions.events.stream`.

```python
BETAS = ["managed-agents-2026-04-01"]

with client.beta.sessions.events.stream(session.id, betas=BETAS) as stream:
    for ev in stream:
        if ev.type == "agent.tool_use":
            print("tool:", ev.name)
        elif ev.type == "span.outcome_evaluation_start":
            print("grading begins")
        elif ev.type == "span.outcome_evaluation_end":
            print(ev.result, ev.explanation)
```